Startup flags in Claude Code can bring in a plugin, an agent, or an MCP config just for one run, which is called sideloading. An organization that wants to shut that path off can have Claude Code refuse those flags at launch. The managed setting that does this is `disableSideloadFlags`, written as `"disableSideloadFlags": true` in the admin-controlled settings file. Skills and agents already sitting in a home directory or in a repo's `.claude/` folder fall outside its scope.